Kodif uses Claude in Amazon Bedrock to convert unstructured customer support data into actionable business intelligence. As Anthropic's case study describes it, Claude analyzes ticket content to identify trends, group similar issues into buckets, and surface emerging problems. Support leaders can then understand real-time patterns and share insights with other departments. Tickets become a view into operational, product, and business challenges that need attention.